The manager of a shared computing cluster gets a request from a protein design group to reserve time for a batch of control sequences. She needs a rough sense of how long to book.

The Binder Gauntlet back-tests page (binder-gauntlet/backtests.md) reports a figure from its own run: the 26 public sequences of its section 1 took under an hour on one data-centre GPU. That run scored known binders and non-binders against the PD-L1 sample target, a 115-residue construct, using ESMFold2 in its fast and full configurations plus Protenix, with five seeds per program. The programs were run in accelerated open builds.

The figure describes that particular batch on that target, and the page gives it alongside its steps for repeating the test on another target.